`initial_events` takes a list of events to send along with the request that creates a session on a self-hosted Claude Managed Agents server. Put a `user.message` event in it, and the agent begins work at once, with no separate send call for the first message. In Python:

```python
session = client.beta.sessions.create(
    agent=os.environ["AGENT_ID"],
    environment_id=os.environ["ENVIRONMENT_ID"],
    initial_events=[
        {
            "type": "user.message",
            "content": [
                {"type": "text", "text": "List the files in the working directory."}
            ],
        },
    ],
)
```